# A conversation about connecting Slack work to outside services with Claude Tag

Priya had four services that she wanted Claude to reach from the support team's Slack channel. Her company is a Claude Enterprise organization, the only kind that can use the Claude Tag API, which is in beta. She asked Marcus, who administers Claude Tag, where to begin.

"Start with the invoicing service," Marcus said. "It takes an API key, so it gets a Bundle credential. That's a secret stored on a Claude Tag Bundle, and it's meant for services that accept an API key, a password or a private key. The Bundle has an ID that starts with `capp_`, and Claude uses its credentials in whichever Slack channels or workspaces we attach it to."

"So Claude holds our key?"

"No. Claude runs something like `curl` against the host over HTTPS. Claude Tag lets the request through and adds the secret, or an access token that it gets with the secret. There's one catch: Claude reads what the service sends back, so if the service repeats the secret in a response, Claude sees it."

Priya moved down her list. "The second one makes you sign in with OAuth."

"Then it isn't a credential that we add through the API. For an OAuth sign-in, a client secret or another such method, we add a connector to the Bundle in claude.ai."

"The third is a public status endpoint with no login at all."

"We allow its host. There's nothing to store."

"And our code on GitHub?"

"GitHub has its own route," Marcus said. "We add the repositories to the Bundle."